**Passing everything typed after a command as one string**

When a user enters `/fix-issue 123` in Claude Code, the prompt can become "Fix issue #123 following our coding standards...". That happens because the command's Markdown file contains a placeholder that receives the whole argument text at once, without splitting it into separate values. In the example from the plugin-dev plugin's command-development skill, the line reads:

```markdown
Fix issue #$ARGUMENTS following our coding standards and best practices.
```

The placeholder that gathers every argument into a single string is `$ARGUMENTS`.